**Q: How is the documentation in the Zoom plugin's Windows Meeting SDK skill laid out, and where did it come from?**

The `zoom-meeting-sdk-windows` skill belongs to the partner-built Zoom plugin in Anthropic's knowledge-work-plugins repository on GitHub, and it covers the native C++ SDK for embedding Zoom meetings in Windows desktop applications. Its documents fall into four types. Concepts explain why and how, Examples hold complete working code, Troubleshooting is for problem solving, and References are for looking information up. On origin, the skill says the documents were created from actual debugging of a non-functional Zoom SDK sample, and it lists the critical discoveries from that debugging alongside the index.